**How Claude Code drops rejected AWS credentials on Amazon Bedrock**

Claude Code normally reuses resolved AWS credentials until five minutes before expiry, or for an hour when they have no expiration. It doesn't wait out that period if the API rejects them. The retried request goes back through the AWS default credential provider chain and obtains new credentials, because a credential error from the API clears Claude Code's in-memory credential cache.